**`BetaMessageIterationUsage`**

`BetaMessageIterationUsage` is the object in the Claude beta Messages API that reports token usage for a sampling iteration, and it has `type: "message"`. It gives `input_tokens` and `output_tokens`, along with `cache_creation_input_tokens` and `cache_read_input_tokens`, which both default to 0. The `cache_creation` field is a breakdown of cached tokens by TTL, or null, and `model` is a Model or null.

```
type: "message"
cache_creation: BetaCacheCreation or null
cache_creation_input_tokens: number   (default: 0, minimum: 0)
cache_read_input_tokens: number       (default: 0, minimum: 0)
input_tokens: number                  (minimum: 0)
model: Model or null
output_tokens: number                 (minimum: 0)
```